Adding one more AWS account, Google Cloud project or Azure subscription can fail because the organization is already at its maximum for the cloud that was picked. Your account team or Anthropic support is who to ask about linking additional accounts. In the Verification Portal for Claude Platform, this situation is reported as “Account limit reached”.